**How 1 MiB is counted for default Claude Code managed settings**

One mebibyte (1 MiB) is the ceiling for a default Claude Code managed settings document. To check a document against it, serialize the JSON in compact form and write every non-ASCII character as a Unicode escape, since the limit is measured on that representation. The cap applies to the `settings` body parameter of Update RBAC Group Default Claude Code Managed Settings, `POST /v1/organizations/claude_code/managed_settings/rbac_group_default`, a beta Claude API endpoint for Claude Enterprise organizations only.